The META-RULE opens the run1-toml Translation Rulebook (Python toml 0.10.2 to TypeScript) in anthropics/code-migration-kit-with-claude-code. It reads: "if two agents could answer a question differently, the answer goes in this file." Translating agents are told to read the whole document before writing any code. Inside loops the rulebook is read-only, so an agent queues an amendment and never applies it itself. The amendment log records that changes are applied at gates by the human or the orchestrator.